**Our inference gateway doesn't have its own login. How do I make Claude Desktop sign users in with our company identity provider and pass that along?**

In Claude Desktop on 3P (third-party deployments), that is the job of the managed-configuration key `inferenceGatewayOidc`, which appears in the app as "Gateway SSO IdP (OIDC)". It takes an object and has been available since version 1.6889.0. It names an external identity provider (IdP) for gateway sign-in, and the token that the user gets from that issuer goes to your gateway as the Bearer credential.

Make your gateway validate the token's audience claim (`aud`). Without that check, it accepts any token from your tenant. The key is also deprecated in favor of `inferenceIdpOidc`, although it keeps working and has no end date.